Four ideas for speeding up a meeting-minutes generator on the Claude API sit on a whiteboard, and the developer plans to run the full test set for every one of them. Those runs are billed, and some of the ideas can be measured with less. The rule is to pick the cheapest route that can actually see the change.

Anything that alters what the model sees or writes across a task needs the whole eval, the project's set of tasks scored for answer quality. Prompt caching, a shorter prompt or a per-call setting can be timed on one request shape. A change acting on the shape of traffic is measured from the logs, and a limit by a count on recorded runs. Whatever route supplies the timing, the eval must still show that quality held before the change is called a win.